Preventing one project from overusing the Claude API, and sharing resources fairly within an organization, is the job of custom workspace limits on Claude Platform. If the worry is the monthly total a workspace spends, the control to set is its spend limit. If the worry is throughput, measured as requests per minute, input tokens per minute or output tokens per minute, the control is its rate limit. Each workspace can be given its own values.